Tool docstrings are mandatory in the Python MCP Server Implementation Guide of Anthropic's mcp-builder skill: every tool must have a comprehensive one with explicit type information. The sample for `search_users` opens with a summary that says what the tool does and also what it does NOT do. Four labeled parts follow: Args, Returns, Examples and Error Handling. The opening lines read:

```python
async def search_users(params: UserSearchInput) -> str:
    '''
    Search for users in the Example system by name, email, or team.

    This tool searches across all user profiles in the Example platform,
    supporting partial matches and various search filters. It does NOT
    create or modify users, only searches existing ones.
```